**`bun run -e` for email-agent migrations**

`bun run -e` takes an inline script, and the email-agent demo in the anthropics/claude-agent-sdk-demos repository uses it to apply an SQL migration from the command line with Bun. The script imports `Database` from `'bun:sqlite'` and `readFileSync` from `'fs'`, opens the database, reads the migration file as `'utf-8'` and calls `db.exec(migration)`.

```bash
bun run -e "
import { Database } from 'bun:sqlite';
import { readFileSync } from 'fs';

const db = new Database('database/emails.db');
const migration = readFileSync('database/migrations/add-imap-uid.sql', 'utf-8');
db.exec(migration);
console.log('Migration complete!');
"
```